**Comparing provider shapes: Google Cloud KMS and Azure Key Vault in Claude API external keys**

The Claude API's `POST /v1/organizations/external_keys` creates a CMEK (customer-managed encryption key) config from a `provider_config` object, which identifies the key management service and gives the auth coordinates. Three `type` values exist: `"aws"`, `"gcp"` and `"azure"`, for AWS KMS, Google Cloud KMS and Azure Key Vault respectively.

The Google Cloud and Azure shapes both have a field called `key_name`, and it means something different in each.

For Google Cloud, `key_name` is the full resource name of the Cloud KMS key. Together with `type`, it makes up the whole config:

```json
{ "type": "gcp", "key_name": "<full resource name of the Cloud KMS key>" }
```

For Azure, `key_name` is just the key's name inside its vault, so two more required fields accompany it. `tenant_id` gives the Azure AD tenant, and `vault_uri` gives the Key Vault data-plane URI, written either as `https://{vault-name}.vault.azure.net` or as `https://{hsm-name}.managedhsm.azure.net`:

```json
{
  "type": "azure",
  "key_name": "<key name within the vault>",
  "tenant_id": "<Azure AD tenant ID>",
  "vault_uri": "https://example-hsm.managedhsm.azure.net"
}
```

Whichever provider is chosen, the response has the same outer form: an `ExternalKey` object of `type` `"external_key"` with the fields `id`, `provider_config`, `attachment`, `geo`, `display_name`, `user_profile_id`, `created_at` and `updated_at`. The `id` identifies the config itself and carries the prefix `ekey_`, as in `ekey_01SDCCSbTxrXDpWc1phhtcfK`. On Claude Platform on AWS, the `id` may instead be an AWS KMS key's ARN, so code shouldn't assume the prefix there.